**Q: For debugging, can Claude Code export the exact API requests and responses it exchanges?**

Use `OTEL_LOG_RAW_API_BODIES`, which is disabled by default. It emits the full Anthropic Messages API request and response JSON as `api_request_body` and `api_response_body` log events, in one of two modes. The value `1` puts bodies inline, truncated at the content limit (60 KB by default). The value `file:<dir>` writes untruncated bodies to disk and puts a `body_ref` pointer in the event.

```bash
export OTEL_LOG_RAW_API_BODIES=1
# or untruncated, on disk
export OTEL_LOG_RAW_API_BODIES=file:/tmp/claude-bodies
```

Bodies can include the entire conversation history. Enabling this implies consent to everything that `OTEL_LOG_USER_PROMPTS`, `OTEL_LOG_TOOL_DETAILS` and `OTEL_LOG_TOOL_CONTENT` would reveal.